A delivery dispatcher's stream ends with a route-assignment call half written and its block never closed. The tool is a strict tool, and the developer is about to echo the call back with the usual bad-arguments error.

That error does not apply here. On the Claude API, unparseable input from fine-grained tool streaming is normally reported in a `tool_result` with `is_error` set to `true` and an `INVALID_JSON` wrapper as its `content`. A strict tool call whose content block stays open is the exception: it gets no such result and is left out of the next request altogether.

Strict tool input can arrive in larger parts or all at once at the end of the call, even with `eager_input_streaming` on, and the block can stay open with its input cut short. The dispatcher should run the tool only when the stop reason is `tool_use`.